`suggestions` is a field of `ToolPermissionContext`, the context object that the Python Agent SDK passes to tool permission callbacks. It holds permission update suggestions from the CLI.

```python
suggestions: list[PermissionUpdate] = field(default_factory=list)
```

Prompts for the Bash tool can include a suggestion whose destination is `localSettings`. If the callback returns that suggestion in the `updated_permissions` field of `PermissionResultAllow`, the rule is written to `.claude/settings.local.json` and persists across sessions.